**Q: My Claude Code mod keeps a value with `$.state.set`. How do I make it stick with the conversation when someone resumes it later, or after the context gets compacted?**

Use `lasts: "transcript"`, which Claude Code 2.1.333 (November 30, 2026) added to `$.state.set` for mods. A value set with that option behaves in these ways:

- It comes back when the session is resumed.
- It comes back on a fork.
- It follows a rewind.
- It survives compaction.

As an example, a mod that records which step of a checklist the conversation has reached can store the step with `lasts: "transcript"`, and the value follows along when the user rewinds.